An organization deciding how its developers will reach Claude Code can choose a Claude subscription, a Console account, a self-hosted gateway, or a cloud provider. Most teams are advised to take the subscription route, which is Claude for Teams or Enterprise. The Console route uses the Claude Console, and the self-hosted route is the Claude apps gateway. The cloud route has three choices: Microsoft Foundry, Amazon Bedrock, and Google Cloud's Agent Platform. Together these make six supported configurations.